**Plan mode and questions with `denyInsteadOfPrompting` in Claude Code**

*Since enabling deny-instead-of-prompting, Claude Code never asks me clarifying questions, and a session I started in plan mode stayed there. Related?*

Yes, both come from the setting. With `permissions.denyInsteadOfPrompting` on (Claude Code v2.1.319 or later), Claude Code leaves three tools out of the session: `AskUserQuestion`, `EnterPlanMode`, and `ExitPlanMode`. The missing `AskUserQuestion` tool accounts for the absent questions, and without `ExitPlanMode` a session in plan mode has no way to leave that mode by itself.

Agent teams are handled differently: a teammate in an agent team retains both `EnterPlanMode` and `ExitPlanMode`. For an unattended session that needs to do more than plan, start it in a mode other than `plan`.